**No setup needed for thinking on Haiku 5.5, and no token budget allowed**

How does a developer get thinking from Claude Haiku 5.5? Nothing has to be added to the Claude API request, since thinking is already on by default. The mistake to avoid is carrying over the older pattern `thinking: {type: "enabled", budget_tokens: N}`, which sets a fixed number of thinking tokens. A request with `budget_tokens` fails with a 400 on this model, whose sole supported mode is adaptive thinking.